**Decision guide: does an idea fit a Claude-powered artifact?**

Claude-powered artifacts are apps built in the Claude app that call Claude through an API. Anthropic's article of July 25, 2025 listed their capabilities, their limitations at that time, and what early users had made. These questions test an idea against those lists.

**Does the app need to call an outside service?** External API calls were not supported; the article marked this limit with "(yet)".

**Must it keep stored data?** The article listed no persistent storage as a current limitation.

**Does it need more than text completion from the API?** Artifacts were limited to a text-based completion API.

**Does it rely on Claude, files, and an interface?** Those were supported. Users can use a Claude API within an artifact, process files, and create rich UIs with React.

**Is there an existing artifact to start from?** Users can see, fork (copy), and customize any artifact.

**Has something similar been built?** Anthropic reported five kinds of app from early users:

- Games with non-player characters (NPCs) that remember conversations and adapt to player choices
- Learning tools that adjust to individual skill levels and give personalized tutoring
- Data analysis apps that take uploaded CSVs and answer follow-up questions asked in natural language
- Writing assistants for work ranging from scripts to technical documentation
- Agent workflows that orchestrate multiple Claude calls for complex tasks